# Timeline: one turn, two model requests, previews on

An operations console built on Claude Managed Agents wants the agent's text to appear as it is generated. Ordinary buffered `agent.message` events cannot do that, since each is held back until its model request completes. The console therefore opens its stream with `event_deltas[]` set to `agent.message`, which enables event deltas (beta), a best-effort preview layered over the authoritative buffered events.

Consider a turn that makes two model requests and is interrupted during the second. Other buffered events are omitted.

```text
session.status_running
span.model_request_start
event_start
event_delta  (one per text fragment)
agent.message
span.model_request_end
span.model_request_start
event_start
event_delta  (one per text fragment)
span.model_request_end
```

**Opening.** `session.status_running` shows up a single time, at the start of the turn. It is not repeated for the second request.

**First request.** This is the order that every model request follows on a turn that completes normally: the start span, the `event_start` announcing the message's `id`, the deltas, the buffered message, and the end span. The console knows the preview is over when an `agent.message` with the announced `id` arrives, and it swaps the preview for that content.

**Second request.** The interruption hits while text is streaming, and in this run the buffered `agent.message` never comes. An error can have the same effect. `span.model_request_end` is delivered regardless, and it means no more deltas will arrive for that preview.

A console that listened only for the buffered event would leave the second preview open indefinitely. Handling both signals closes the first preview by matching its `id` and the second at the end span.